The ticket for a food-truck ordering startup reads: "List what we need so the menu agent remembers supplier quirks when it runs on our boxes." The engineer who picked it up wants a checklist before touching any machine.

What she is enabling is memory stores in a self-hosted sandbox for Claude Managed Agents (beta on the Claude API). Her own worker process mounts the stores, and four things must be in place:

1. **A capable worker:** the `ant` CLI 1.33.0 or later, or `EnvironmentWorker` from the Python, TypeScript, or Go SDK.
2. **A POSIX filesystem:** Windows hosts are not supported.
3. **A writable `/mnt/memory` directory:** macOS needs its own setup, because its root volume is read-only.
4. **The work item's secret:** a work item is what the worker claims for a session. If the startup's own code launches the worker, that code must forward the secret to it.